Some organizations use the Claude API without any ceiling on monthly spend, and their limits are worked out with their account team. That arrangement is the Custom tier. Seeing the label in the Claude Console does not always prove membership, since Claude Models on Google Cloud (Anthropic managed) and Claude Platform on AWS display it to all organizations while keeping the standard tier caps in effect.